**Can I just resend the identical request after a Claude API 409?**

Deal with the cause first. HTTP 409 `conflict_error` means your request clashes with the current state of a resource. One example is a resource that was modified concurrently. Another is a value that has to be unique but is already in use. The right order is to resolve the conflict and then retry.

For a uniqueness clash, resolving it might mean choosing a value that isn't taken. Note that the Claude API SDK counts 409 among the statuses it retries on its own, up to two times by default, unless an `x-should-retry` header says otherwise. The Go SDK retries some create methods in fewer cases.